Limited networking and access to one named host can be combined in the same Claude Managed Agents cloud environment. Under the `managed-agents-2026-04-01` beta, the developer keeps the networking type at `limited` when calling `POST /v1/environments` and adds the host name to an array called `allowed_hosts`. The `networking` object within `config` then looks like this:

```json
"networking": {
  "type": "limited",
  "allow_package_managers": true,
  "allow_mcp_servers": true,
  "allowed_hosts": ["api.example.com"]
}
```